**First time adding compaction. Where do I begin?**

*I only have an afternoon, and I don't want to learn the wrong variant of this Claude API feature.*

Spend the afternoon on compaction on demand. Compaction replaces a conversation's older turns with a summary that Claude writes on the server, and in the on-demand kind your application decides when that happens by sending a request. It covers more common use cases than the other kind, compaction at a token threshold, where the API compacts once input tokens reach a trigger you set. Beta status won't break the tie, because both are in beta. The rule is to use on-demand compaction wherever it is available. One place it is not available is message threads, so check whether your application uses them, and check platform support.